The proposal card is how Claude presents settings it suggests for a Claude Code cloud environment, the configuration a cloud session runs in. Accepting the card saves its settings to the environment, so review them before you accept. Include any setup script in that review: this script runs before Claude starts working, and it runs as root. If the card holds a key, token, or password that you don't want Claude's commands to read, decline it.